**When an MCP resource beats a search tool**

*Q: We keep an agenda for each company event, and staff want Claude to book rooms from them. I was going to add a search tool to our MCP server. Is there a better way?*

Add each agenda as a resource, which is data a person can attach to a message. With a search tool, Claude has to work out which agenda the staff member means, even though the staff member already knows. Picking it from a menu is also quicker than describing it or pasting it in. In the Claude app, someone picks the spring workshop agenda, writes "Book a room for each session," and the agenda arrives with the message. Resources work in Claude Code too, but not through the Claude API's MCP connector (beta), which currently supports only tools.